`steering-examples.json` in the Renewal Watcher template (anthropics/claude-for-legal) holds three example steering events for the contract-renewal agent. The first example is the one used by the default Monday-morning sweep. The other two cover ad-hoc runs scoped to a counterparty and deviation checks carried out after a contract is signed.